**Linked billing's release status**

Linked billing is available in beta on the Claude API. Claude Platform OAuth, through which a customer approves a developer's app, is a Beta Service, meaning prerelease software. Its endpoints, parameters and behavior can change while the beta lasts, and it might not be suitable for production use. The terms that govern it are the developer's agreement with Anthropic, for example the Commercial Terms of Service, together with the Service Specific Terms.